The `authorization_token` of a `github_repository` resource in Claude Managed Agents (beta) authenticates Git operations on a GitHub repository attached to the session. `git pull`, `git push` and GitHub REST calls are routed through a git proxy, which injects the token once the request has left the sandbox. Because injection happens on Anthropic's side, the token is not placed in the sandbox where the agent's code runs.